Omar, a data analyst, holds three certificates from anthropic.skilljar.com and is halfway through a fourth course. He wonders whether importing into Claude Academy will reset the dates on his certificates or lose his spot. The import brings over nearly all courses and every certificate. Each certificate turns up in Academy as a completion badge bearing its original date, so his three keep the dates he earned them. What doesn't travel is his position inside the unfinished course. For that one, he can begin it again in Academy, or complete it on the old site at least two days before that site closes in early December.